**Briefing: settings and policy scopes in Zoom Phone**

Four Zoom Phone resources with similar names govern settings or policy for a site or a user, and each has its own granular OAuth scopes. The details here come from the granular scopes reference in the Zoom plugin in Anthropic's knowledge-work-plugins repository. "Unsuffixed" means a scope that ends without `:admin` or `:master`.

*Site settings* have the fullest set of actions. A phone site setting is fetched with `phone:read:site_setting`, added with `phone:write:site_setting`, changed with `phone:update:site_setting` and removed with `phone:delete:site_setting`. All four are listed with an `:admin` or `:master` suffix.

*Profile settings* belong to a user and go by `user_setting`. Two scopes apply: `phone:read:user_setting` for getting them and `phone:update:user_setting` for updating them. Both come unsuffixed and also with `:admin` or `:master`.

*Shared access settings* also belong to a user. The Users table gives `phone:write:shared_setting` for adding one, `phone:update:shared_setting` for updating one and `phone:delete:shared_setting` for deleting one, each unsuffixed or with either suffix.

*User policy* has a read scope and an update scope, as profile settings do, but a narrower choice of form. Policy details are retrieved with `phone:read:user_policy` and the policy is changed with `phone:update:user_policy`, in both cases only with `:admin` or `:master`.

Of the four resources, `user_setting` and `shared_setting` have unsuffixed scopes, while `site_setting` and `user_policy` do not.